**Does embedding a summary alongside each chunk really improve retrieval? I'd like actual numbers before I rebuild my index.**

It did in the recorded run of the Claude Cookbook's retrieval augmented generation (RAG) guide, published July 2, 2024. Its Level 2, Summary Indexing, embedded each chunk's heading, text and summary together with Voyage AI's `voyage-2` model and retrieved the top 3 results. Over 100 evaluation questions it finished with:

- Average precision of 0.4533, against 0.43 for basic RAG
- Average recall of 0.7142, against 0.66
- Average mean reciprocal rank (MRR) of 0.7733, against 0.74

Recall gained the most. The knowledge base was the Claude Documentation, and the recorded run used Claude 3 Haiku for generation and Claude 3.5 Sonnet as the judge. The guide warns that re-running on current models will give different absolute values.